**Q: A colleague told me that Anthropic's January 2027 government cyber webinar was billed as a guide to replacing security analysts with Claude. Is that how it was pitched?**

A: No. Anthropic announced "Best Practices for Government: Cyber Defense and Incident Response with Claude" as a session about analysts using Claude in their own work. The description names three things that analysts could do with it: build on their skills, start investigations with more context, and "focus on the decisions that need their expertise." The announced topics also included how analysts can check Claude's work before anyone acts. In Anthropic's description, the analysts are the people who use Claude, review its work and make the decisions that call for expertise.